To trace decisions, a backend engineer at a bike-share operator generates a fresh UUID whenever Anthropic calls her approval service. Her proxy logs only headers, her application logs only bodies, and the two never line up.

Inference hooks frames, the signed requests Anthropic sends to a Claude Enterprise organization's AI security server, already carry a shared key. The body's `request_id` is an opaque identifier for correlation, assigned per frame, and it equals the `webhook-id` header. Logging `webhook-id` at the proxy and `request_id` in the application lets her join the records. The `webhook-*` headers arrive only once the organization has a signing secret.

For the organization behind a request, she can record `tenant_id`. It is also opaque, and its type is string or null, so the log column must accept empty values.

```json
{"request_id": "req_abc123", "tenant_id": "11111111-1111-1111-1111-111111111111"}
```